A secure-coding course answers questions such as "How do I prevent buffer overflows in C?" and hands refused ones to a second model. The instructor wants each answer labelled with the model that wrote it, and the developer has been tracking that with a hand-set flag.

The response already says. Anthropic's Python example for fallback credit recovery (Claude API beta, header `fallback-credit-2026-07-01`) sends the original request to `claude-opus-5-5` and every retry to `claude-opus-4-8`, whether that retry continues the partial response, resends with the refusal's token, or drops the token. A successful retry overwrites `response`, and `print(response.model)` at the end shows which model produced the final answer. In condensed form, with `send` wrapping `client.beta.messages.create`:

```python
response = send("claude-opus-5-5", messages)
details = response.stop_details
if details and details.type == "refusal" and details.fallback_credit_token:
    response = send("claude-opus-4-8", messages, details.fallback_credit_token)
print(response.model)
```

The full pattern also steps down to simpler retries on 400 errors.